Writes in the AppFollow AI Toolkit plugin for Claude follow a three-step ritual, preview→approval→confirm, and the toolkit's skills share one vocabulary of MCP (Model Context Protocol) error codes. Both rules come from a single skill that is always loaded, applies to every toolkit skill, and carries the instruction "Read this before calling any AppFollow MCP tool." That skill is `using-appfollow`.